Whether an Anthropic program works where you use Claude depends on whether that platform offers the program. To find out for the Cyber Verification Program, consult the list of supporting platforms in the Claude Help Center before you link. If a platform lacks the program, connecting your AWS account, Google Cloud project, or Azure subscription as a linked cloud account doesn't change that.